While tidying up before launch, the maker of a crossword-clue generator finds the conversations from last month's experiments still available. He had expected them to vanish when each run finished, and he wants an accurate line about stored data for his project notes.

His app runs on Claude Managed Agents, which is in beta. There, a session is a stateful resource, and its transcript persists until the developer deletes it. Clearing out the experiments is therefore his job: the old transcripts remain unless he removes them, so a deletion step belongs in his test routine.

For the project notes, the relevant term is zero data retention (ZDR). Claude Managed Agents is not eligible for ZDR. The one exception is self-hosted Managed Agents under Legacy ZDR.